Some clusters don't let programs stay running on the login node, which gets in the way of connecting them to Claude Science (beta) as your own compute. The answer is to run the **Add compute** command from within a job. Two limits apply: the compute node must have internet access, and the connection lasts only as long as the job. Launch that job with this command:

```
srun --pty bash -l
```